**Q: There seem to be two flavors of Claude on Google Cloud. Does it matter which one I use if I care about thinking?**

It matters if Managed Agents is part of your plan. Thinking is the feature that has Claude work through a problem before answering, and the two offerings list it differently.

Claude Models on Google Cloud (Anthropic managed) offers thinking through the Messages API and through Managed Agents, for all models in both cases. Claude Models on Google Cloud (Google managed) lists thinking through the Messages API alone, also for all models.

For an app that only makes Messages API calls, thinking is available on either offering. For thinking in Managed Agents, where it's always on and the agent definition has no `thinking` field, the Anthropic managed offering is the one that lists it.